**Hooks missing from an Agent SDK trace**

If a Claude Agent SDK trace shows model requests and tool calls but nothing for hooks on an event like `PreToolUse`, check whether detailed beta tracing is on. `CLAUDE_CODE_ENHANCED_TELEMETRY_BETA=1` alone does not record hook activity. Two more variables are needed together, `ENABLE_BETA_TRACING_DETAILED=1` and `BETA_TRACING_ENDPOINT`, and setting them alters the destination of your logs and traces as well. Once they are set, hooks that run for a logged hook event appear as `claude_code.hook` spans.